Priya leads a small team that wants to capture live audio and transcripts from its company's Zoom calls. Before assigning the work, she wants to know what must already be in place.

The product for this is Zoom Realtime Media Streams (RTMS). The RTMS quickstart in the Zoom plugin for Claude, a partner-built plugin in Anthropic's knowledge-work-plugins repository, names four prerequisites:

1. Node.js 20.3.0 or later, with 24 LTS recommended.
2. A Zoom app that fits the product.
3. A configured webhook endpoint.
4. A server able to handle WebSocket connections.

The right app depends on where the media comes from. Meetings and webinars call for a General App, Video SDK calls for a Video SDK App, and Zoom Contact Center Voice calls for an approved Contact Center / RTMS integration. Priya's team works with ordinary meetings, so it needs a General App.